**Q: I'm new to Google Cloud. Is `CLAUDE_CODE_USE_VERTEX=1` all it takes to run the commerce-agents Agent SDK agents on Vertex AI?**

Not quite. GCP Vertex AI needs three variables for the Agent SDK runtimes in Anthropic's commerce-agents repository: `CLAUDE_CODE_USE_VERTEX=1`, `ANTHROPIC_VERTEX_PROJECT_ID` and `CLOUD_ML_REGION`. Authentication uses Application Default Credentials. Model ids are first-party ids, with one difference in form: an `@` comes before a date, as in `claude-haiku-4-5@20251001`. A fourth variable, `ANTHROPIC_VERTEX_BASE_URL`, is optional. Add them to `options.env` before you open `ClaudeSDKClient`, so the Claude Code CLI that the SDK starts can read them.